Keeping track of metadata such as citation counts and journal quality while working through complex scientific literature is a kind of contextual reasoning that, in the words of FutureHouse's Skarlinski, "significantly improves our final outputs" relative to other approaches. The model credited with it was Claude 3.7, which Skarlinski described in Anthropic's FutureHouse case study as "an excellent model for orchestration."